**Choosing how a production MCP App widget talks to Claude**

A production MCP App widget benefits from a host connection that covers every request the host may send, rather than only the few a developer wires up. Writing a minimal `postMessage` bridge by hand is possible, but such a bridge silently drops requests like `ui/resource-teardown`, which asks the widget to clean up before unmount. The recommended choice for production, covering the whole host request surface, is the `App` class exported by the `@modelcontextprotocol/ext-apps` SDK.